**Why don't Claude Tag domain field names match across SDKs?**

*Our services use Rust, Ruby, Java and Go. I figured the JSON names would carry over unchanged, but I can't find `match` in Rust or `methods` in Ruby.*

The names differ by language for domain entries in the Claude Tag API (beta, Claude Enterprise organizations only). Rust names `match` as `request_match`, and Ruby names `methods` as `http_methods`. Java and PHP use camelCase, while C# and Go capitalize the first letter.

| JSON field | Java | PHP | C# and Go |
| --- | --- | --- | --- |
| `path_patterns` | `pathPatterns` | `pathPatterns` | `PathPatterns` |
| `read_only` | `readOnly` | `readOnly` | `ReadOnly` |
| `bundle_domain_id` | `bundleDomainId` | `bundleDomainID` | `BundleDomainID` |

In C# and Go, `match` becomes `Match`. Watch the ID suffix: Java writes `Id`, and PHP writes `ID`.